**Credit match failed after I added adaptive thinking**

*Claude Opus 5 refused, so I retried on Claude Opus 4.8 with my credit token and added `thinking` so that it would reason. The token didn't match. Why?*

The added field is the cause. Putting `thinking` on the retry alone fails the match for the credit token that redeems fallback credit.

Your reason for adding it was sound, because Claude Opus 4.8 runs without thinking when a request has no `thinking` field. The fix belongs earlier: send this on the first request as well as on the retry.

```json
{"thinking": {"type": "adaptive"}}
```

With the field present from the start, Claude Opus 4.8 thinks, and `thinking` no longer differs between the two requests.